**My coworker can use self-hosted Claude Managed Agents and I can't see it at all. Is there a toggle in settings that I flip myself?**

Access to self-hosted Claude Managed Agents is requested through your Anthropic account team, so that is the route for an organization that lacks it. Since your coworker already uses it, check first whether you belong to a Claude Console organization that has access. If you do, you don't need a new request: sign in to the Claude Console at https://platform.claude.com and switch to that organization. Should you turn out not to be a member of any organization with access, contact the Anthropic account team and ask for it.